An operations engineer runs a Model Context Protocol (MCP) server for a retailer's reporting system. It can track slow tool calls for later pickup, but it cannot do that for resource reads, and on busy days it cannot do it at all. He wonders how a fixed up-front declaration could describe that.

The authors of MCP proposal SEP-1686 (Tasks, created 2025-10-20) saw the same difficulty and left capability declarations out. A server may offer tasks, which are requests with queryable state and results, for some request types only, and support may shift with runtime conditions such as load or resource availability. Granular declarations per request type would significantly complicate the protocol for little benefit. In this design, his server ignores task metadata where it lacks support and answers normally.

SEP-1686 records the experimental `2025-11-25` feature; the current specification holds the authoritative requirements.